To make a credential safe for wide sharing, a developer at an auction-house software firm created it with the change permission only and left off both viewing permissions. She reasoned that a key which can't see anything can't do much.

For Claude Tag, that reasoning fails. An Enterprise Admin API key has separate scopes in the Claude Tag API (beta, Claude Enterprise organizations only) workflow for plugins:

- `read:claude_tag` reads a Bundle's plugins.
- `write:claude_tag` changes them.
- `read:plugins` finds the organization's plugin IDs.

A Claude Tag Bundle gives Claude tools in Slack and can load plugins into Claude's sessions. A key that has `write:claude_tag` but lacks `read:plugins` or `read:claude_tag` can still add a plugin to a Bundle, and that plugin's hooks and MCP servers run in sessions that use the Bundle. Dropping the read scopes leaves that ability intact, so she still has to restrict who holds the key.